A product designer keeps capturing her screen, hunting for the image on the desktop, and then dragging it into a chat just to show Claude an error dialog from another app.

Claude Duet for Mac can capture the window directly. She clicks "+", chooses "Take Window Screenshot," and picks the other app's window. The timing has two stages: the picture uploads as soon as she picks the window, and Claude sees it when she sends it. She should check what the window shows before picking it, because the upload happens at that moment and doesn't wait for sending.

For files that already exist, such as an exported mockup, the app offers three ways to share: attach the file, drop it in, or open it with the app.